ShipHero MCP, the plugin that connects Claude to a ShipHero account, is authorized with the user's own ShipHero login. The user signs in with their ShipHero credentials and, during authorization, picks one of two access levels: read-only or read-write. Write access is optional, so the plugin can be authorized with read-only access.